When multiple forks were started at once in Claude Code, one could try to begin work that belonged to another. Release 2.1.307 addressed this by informing every fork which launch belongs to it, and the Claude Code changelog says this makes such mix-ups much less likely. The improvement applies to fork subagents launched together.